Making higher throughput as frictionless as possible was the purpose of a growing investment in automation, which covered CI/CD (continuous integration and delivery) and the use of Claude to build AI code review agents. Andy Fang described this work at DoorDash, the company he co-founded, when Boris Cherny asked on Office Hours how it uses Claude Code. He said adoption was widespread across the organization in two forms: Claude Code itself, and Claude models running within other harnesses.